Priya inherited a workstation whose shell profile is full of exports that a former teammate added. She wants to check on her data-pipeline session from a tablet in the lab. Claude Code's Remote Control is built for this, since it links claude.ai/code or the Claude mobile app to a session on her machine. Running `/remote-control` gives her "Remote Control requires feature-flag evaluation".

The error means that an environment variable which turns off feature-flag evaluation is set. Priya doesn't have to comb through the whole profile, because the full message names the variable Claude Code found, and the fix depends on which variable that is.

Her colleague with the same exports on an older install reads different words. On Claude Code versions before 2.1.154, this configuration produced "Remote Control is not yet enabled for your account" instead.